**Q: Hit Retry, still getting "Couldn't connect to Microsoft Graph" in Claude for Outlook. Now what?**

Take it to your Microsoft 365 administrator and ask whether they have completed Microsoft Graph consent, the one-time approval that lets Claude for Outlook read mail and calendar data for your organization.

What you send them depends on the button your setup screen shows:

- With "Copy error for support", select it and send the copied text.
- With "Copy link for your admin", select it and send the link.

While you wait, "Continue without mailbox access" lets you use Claude. Triage, search, and free/busy lookups remain off until the connection works.